`tracker_dashboard` is a tool in Saga — Project Tracker for AI Agents, a project-tracking plugin in the Claude marketplace. A single call to it gives a full overview of the project together with a summary in natural language. Saga's listing says that this one call provides the full project context that an AI assistant needs to resume work.